**Locating the content block that failed to download**

Finding the image or document behind a `media_download_failed_error` in a Claude Managed Agents session (beta, Claude API) takes two values: the event that holds the block and the block's place in that event's `content`, counted from zero. The error supplies them as `event_id` and `content_index`, so a `content_index` of 0 points to the first block. An unknown event or an unknown position is given as null. Three related `session.error` types, `file_not_found_error`, `image_dimensions_too_large_error` and `media_processing_failed_error`, have the same two nullable fields.